**Decision guide: choosing a grading method for a Claude eval**

An eval runs test prompts through Claude and scores each output against a reference called the golden answer. The Claude Cookbook recipe "Building evals" (March 3, 2024), whose code uses `claude-opus-4-8`, describes three common ways to produce the score: code-based grading, human grading and model-based grading.

**Can the output be checked mechanically?** If so, choose code-based grading. It relies on standard code, mostly string matching and regular expressions. Typical checks test whether the output exactly matches an answer or whether it contains one or more key phrases. The recipe rates this by far the best method when an eval can be designed for it, since it is very fast and highly reliable. Many evaluations, however, do not allow this style of grading.

**Does scoring need judgment about content or style?** Consider model-based grading, in which you write a grader prompt for Claude. The recipe describes Claude as highly capable of grading itself and able to grade a wide variety of tasks that might historically have required people. Its examples are analyzing tone in creative writing and assessing accuracy in free-form question answering.

**Does neither option fit?** Human grading remains. A person reads the model's answer, compares it with the golden answer and assigns a score. This is the most capable method because it can be used on almost any task. It is also extremely slow and expensive, particularly on a large eval, so you should mostly avoid designing evals that depend on it.